An administrator who wants every future workspace to have Anthropic Human Review switched off, or switched on, can make that a requirement on Claude Platform. Anthropic then refuses a request to create or change a workspace that breaks it. The requirement is part of the optional **Policy for new workspaces** for Enterprise Frontier Safeguards (beta), found on the Claude Console's Data retention page with **Organization** selected. Within the policy, the control is labeled **Who reviews flagged cases?**.